For a quarterly review, a finance analyst runs a script that requests skill activity one day at a time, ninety times over, and then stitches the files together in a spreadsheet.

One range query can replace that loop. On the Claude API's Get Skill Usage endpoint (Claude Enterprise plan, API key with the `read:analytics` scope), sending `starting_date` switches on rollup mode, in which each entity gets a single row aggregated over the whole range rather than one day's numbers:

```
GET /v1/organizations/analytics/skills?starting_date=2026-01-01&ending_date=2026-04-01
```

`starting_date` is a UTC date in YYYY-MM-DD format, it is inclusive, and it cannot be earlier than 2026-01-01. The `ending_date` shown is exclusive, so this call covers January through March. She must drop the `date` parameter from her script, because `date` and `starting_date` cannot be combined.